Before writing any code, the developer of an aquarium stocking app has a design choice: users' tank photos are larger than Claude accepts unchanged, and the app must circle each fish.

The Claude API downscales an oversized image to the largest aspect-preserving size within the model's long-edge and visual-token limits, and returns pixel coordinates for that size. Two approaches handle this.

The most reliable is to resize before sending. The app computes the size Claude would pick, shrinks the photo to it, and uses the coordinates unchanged on that resized copy. Marking the original photo still requires scaling them up.

The alternative is to send the original and rescale the results: clamp x and y to the resized width and height, compute `x_original = x * original_width / resized_width`, and do the same for y. The limits used must belong to the model that was called.